**Q: I'm new to the Claude Agent SDK in TypeScript. When Claude asks my user to choose between options, I only get a label and a description. Can I get something visual to show next to each choice?**

Yes, but you have to turn it on. Claude's clarifying questions arrive as calls to the `AskUserQuestion` tool, which your `canUseTool` callback receives. The query option `toolConfig.askUserQuestion.previewFormat` adds a `preview` field to the options in those questions, so your app can display a visual mockup beside the label. It accepts `"markdown"` or `"html"`.

The setting is unset by default. In that state Claude generates no previews and the `preview` field is absent, which is why you see only `label` and `description`. Once it is set, `preview` can still be missing from some options, so check for `undefined` before rendering.